# How to Create a GitHub MCP Agent in Go with Claude Managed Agents

These steps build an agent for Claude Managed Agents (beta) using the Go SDK, `github.com/anthropics/anthropic-sdk-go/v2`. The agent uses tools from GitHub's MCP (Model Context Protocol) server.

1. **Pick the model.** `Model` takes a config struct with an `ID` field: `anthropic.BetaManagedAgentsModelConfigParams{ID: "claude-opus-5-6"}`.
2. **Declare the server.** Add an `anthropic.BetaManagedAgentsURLMCPServerParams` value to the `MCPServers` slice, with a `Name` and a `URL`.
3. **Expose its tools.** Append an entry to `Tools` with `OfMCPToolset` set, and make its `MCPServerName` equal to the name chosen in step 2.
4. **Leave credentials out.** The server declaration takes no authentication. Store the credentials in a vault, the credential store that a session attaches later.

```go
agent, err := client.Beta.Agents.New(ctx, anthropic.BetaAgentNewParams{
    Name: "GitHub Assistant",
    Model: anthropic.BetaManagedAgentsModelConfigParams{
        ID: "claude-opus-5-6",
    },
    MCPServers: []anthropic.BetaManagedAgentsURLMCPServerParams{{
        Name: "github",
        URL:  "https://api.githubcopilot.com/mcp/",
    }},
    Tools: []anthropic.BetaAgentNewParamsToolUnion{
        {
            OfMCPToolset: &anthropic.BetaManagedAgentsMCPToolsetParams{
                MCPServerName: "github",
            },
        },
    },
})
if err != nil {
    panic(err)
}
```

The string `"github"` appears twice on purpose: once as the server's `Name` and once as the toolset's `MCPServerName`. That shared value is how the toolset refers to the declared server. Agents are persistent, so run this call during setup, store `agent.ID`, and pass it to each session instead of creating an agent in the request path.